Once a website is live, its owner may want to change it, reply to messages sent through its contact form, or attach a domain that they own. A plugin listing in the Claude marketplace states that, after publication, the plugin "helps you edit it, answer its contact-form messages and connect your own domain." That listing belongs to Sitelas, the plugin for building, editing and publishing websites from the conversation.